**One setting copied across three models at a film festival**

A film festival tries Claude Opus 4.7, Claude Opus 4.6 and Claude Sonnet 4.6 for entering screening slots in desktop scheduling software, and its developer uses the same `effort` value for all three.

These models support computer use only through the `computer_20251124` tool version, which requires a beta header. For that tool, Anthropic's internal benchmarking suggests different defaults for `effort` when computer use is combined with thinking:

- **Claude Opus 4.7:** `high` as the default, and `low` for high-throughput or cost-sensitive workloads.
- **Claude Sonnet 4.6 and Claude Opus 4.6:** `medium` as the default, which gives the best accuracy-to-cost ratio on these two models.

The developer therefore chooses the value per model, with `high` for the Opus 4.7 trial and `medium` for the other two.